**Reviewing a pull request that turns on tool calls from code**

*Reviewer's question:* A colleague's PR lets Claude call our tools from its sandbox. The config still has strict schemas on and parallel calls disabled. I figured those flags are independent of how a tool gets invoked. Approve?

*Answer:* Hold off, because neither flag is supported with programmatic tool calling on the Claude API. That feature has Claude write code that calls your tools inside a code execution container, and it requires `code_execution_20260120` or a later tool version. The two incompatible settings are:

- `strict: true` on a tool, which belongs to structured outputs.
- `disable_parallel_tool_use: true`, the parallel tool use setting.

Ask for `strict: true` to come off the tools meant for programmatic calling, and for `disable_parallel_tool_use: true` to come out of those requests.